**`drawWithRetry` helper for Zoom Camera Mode**

`drawWithRetry(drawFn, maxRetries = 5)` is a helper shown in the Zoom plugin's Layers API reference as a fallback for the Camera Mode CEF race condition, in which draw calls may fail before CEF (Chromium Embedded Framework) has initialized. It retries with exponential backoff, waiting `200 * Math.pow(2, i)` milliseconds after failed attempt `i`, and rethrows the error when the last attempt fails.

```javascript
async function drawWithRetry(drawFn, maxRetries = 5) {
  for (let i = 0; i < maxRetries; i++) {
    try {
      await drawFn();
      return;
    } catch (error) {
      if (i === maxRetries - 1) throw error;
      await new Promise(r => setTimeout(r, 200 * Math.pow(2, i)));
    }
  }
}
```